A 400 response to an Admin API invite can come from a domain restriction: certain Claude Console organizations allow invites to their own email domain and nowhere else. Where the address is accepted, the recipient really does receive an email with a sign-up link, and the role in the request applies once they accept. Back comes an invite object whose fields include `id`, `email`, `role`, `expires_at` and a `status` such as `pending`. In the Anthropic Python SDK (1.1.0 or later), with an admin-authenticated `client`, the call is `invites.create()`:

```python
INVITE_EMAIL = os.getenv("INVITE_EMAIL")
invite = client.beta.organization.invites.create(email=INVITE_EMAIL, role="user")
```